**Q: `verifiedPeerPid` is kernel-verified, so I can authenticate peer messages with it in the TypeScript Agent SDK, right?**

Treat it as provenance, not as an authentication token. On a `peer` origin, `verifiedPeerPid` (Claude Code v2.1.216 or later) is the ID of the process that connected to the session's cross-session messaging socket. The kernel verifies it, and it is read from the connection itself rather than the payload.

That leaves two gaps. When another process forwards the message, the value identifies the forwarder rather than the author. Process IDs can also be reused.

The field is absent when Claude Code can't verify the process, such as on Windows or for a message that didn't arrive through the socket. Treat a cross-session message without it as unverified.